**Can my Claude Code Discord bot show that it saw a message? I'd love to use our server's own emoji for that.**

It can, through the Discord plugin's `ackReaction` setting, which reacts to each inbound message on receipt as a "seen" acknowledgment. A Unicode emoji works directly, and an empty string turns the reaction off:

```
/discord:access set ackReaction 🔨
/discord:access set ackReaction ""
```

A custom server emoji takes a little more work, because it must be given in the full `<:name:id>` form. To find the ID, right-click the emoji in Discord and copy its link. The ID is at the end of that URL.